An operations lead at a bicycle-rental company has inherited a chatbot that answers riders' questions about docking stations. She wants to review what the company signed up for and how it pays, and she has been searching old emails for an Anthropic account page. The chatbot runs on Claude Models on Google Cloud (Anthropic managed): Anthropic operates the Claude API, and the company reaches it through a Google Cloud project.

Subscription and billing for this offering are managed in Google Cloud Marketplace, at https://console.cloud.google.com/marketplace. The subscription began there too, when someone found the **Claude Models on Google Cloud (Anthropic managed)** listing, clicked **Subscribe**, and completed the purchase flow. Google Cloud handles billing for the offering, which is why Marketplace is the place to look.

If something about the bill still needs a person's answer, Google Cloud Support (https://cloud.google.com/support) takes billing questions.